`ListRootsResult` is what a Model Context Protocol (MCP) client returns for a server's `roots/list` request. It contains a `roots` array of `Root` objects, each representing a directory or file that the server can operate on. The type is deprecated as of protocol version 2026-07-28. This result lists two repositories:

```json
{
  "roots": [
    {
      "uri": "file:///home/user/repos/frontend",
      "name": "Frontend Repository"
    },
    {
      "uri": "file:///home/user/repos/backend",
      "name": "Backend Repository"
    }
  ]
}
```